**Q: Slash commands in Enterprise Search: how many, and what do they do?**

Anthropic's Enterprise Search plugin, from the knowledge-work-plugins repository, has two commands. `/search` searches across all connected sources in one query. `/digest` generates a daily or weekly digest of activity across all sources. A source is a connected company tool such as chat, email or cloud storage.

When you invoke them, the plugin's name comes first, giving `/enterprise-search:search` and `/enterprise-search:digest`:

```
/enterprise-search:search what's the status of Project Aurora?
/enterprise-search:digest --daily
```

The first line asks a specific question in plain language, and the second reports what happened today across your connected tools.